**Q: What does policy-monitor check when the footprint includes GLBA?**

With a GLBA / Reg P entry, meaning a financial institution handling NPI (nonpublic personal information), the policy-monitor skill in Anthropic's claude-for-legal privacy-legal plugin diffs practice against the GLBA initial and annual privacy notice. The reference is 12 C.F.R. Part 1016, or the functional regulator's equivalent. Three kinds of change get flagged when the Reg P notice doesn't reflect them: new NPI categories, sharing with non-affiliated third parties, and changes to opt-out mechanics. The skill's own example is a DPA (data processing agreement) signed with an analytics vendor that receives NPI. If the Reg P notice has no matching update, the skill counts that as a gap.